A new sales development rep keeps lengthening his instructions to Claude, hoping the emails will finally sound like him. Shahboz Ibragimov, who built an agent fleet on Claude Managed Agents at Anthropic Japan, offered different advice on October 16, 2026. A detailed prompt isn't needed every time, he said: "Describe the job once, let Claude draft, fix the draft, and let it keep the fix." He also holds that the knowledge base matters more than the prompt. Every correction and past interaction is saved where all his agents can read it and write to it, so Claude takes its context from there instead of from a longer prompt. Getting the drafts to sound like him took a few hundred cheap rounds of drafting, fixing and saving.